A registry outage stops new sandbox pods from starting in a default Kubernetes install of self-hosted Claude Managed Agents. You can have the nodes run images they already hold instead. The trade-off is that a new image pushed under an existing tag does not replace the old one on those nodes, so every image needs a tag that hasn't been used before. To choose this behavior, give `image.pullPolicy` the value `IfNotPresent` in the sandboxes chart's `cma-values.yaml`.